Users who start at your product and sign in with Claude (beta) finish with an account session but without your connector, since that sign-in doesn't add it to Claude. To close the gap, point them to your connector's listing at `https://claude.ai/directory/connectors/SLUG`, where `SLUG` stands for the listing's slug. Put that link on the page shown right after sign-in, as a button labeled **Connect to Claude**.